Instrument Data to Allotrope, a Claude skill that converts raw lab instrument files into Allotrope Simple Model (ASM) JSON or flattened 2D CSVs, delivers more than converted data. It also generates Python parser code that can be exported. Data engineers use that code to replicate the same conversion reliably in their production pipelines.